**Vaults: what the sandbox gets and what goes on the wire**

Vaults in Claude Managed Agents (beta) separate holding a secret from using it. For an environment variable credential, code in the sandbox reads a placeholder. The real value is inserted only into outgoing HTTPS requests, and only for hosts the credential allows, so the model has no direct reach to it. One gap remains: responses are delivered to the sandbox unredacted, so a service that returns the secret, such as an endpoint echoing request headers, exposes it. Environment variable credentials are not available with self-hosted sandboxes.